PDFs are cited by page range and plain text documents by character range, so C# code handling both from the Claude API needs two switch branches. Page ranges arrive as `StartPageNumber` and `EndPageNumber` on a `CitationPageLocation`. Character ranges arrive as `StartCharIndex` and `EndCharIndex` on a `CitationCharLocation`. Either type supplies the quoted passage in `CitedText`.

```csharp
foreach (var citation in text.Citations ?? [])
{
    switch (citation.Value)
    {
        case CitationPageLocation p:
            Console.WriteLine($"pp. {p.StartPageNumber}-{p.EndPageNumber}: {p.CitedText}");
            break;
        case CitationCharLocation c:
            Console.WriteLine($"[{c.StartCharIndex}, {c.EndCharIndex}]: {c.CitedText}");
            break;
    }
}
```